Sofia, a marketing operations manager, hears that a colleague's Slack channel has an add-on for Claude that her own #campaigns channel seems to lack. She is about to file a ticket with IT just to learn what her channel has and to request the missing piece.

She may be able to handle it herself. In Claude Tag, Claude in Slack, the channel's Configure page has a **Tools and access** tab, and the **Plugins** card on that tab lists the channel's plugins. Sofia can add plugins from the same card, unless an admin has restricted editing to admins.

To get there, she clicks **Configure** in the footer of any Claude reply in #campaigns, or sends `@Claude !configure`, and signs in to her Claude organization on claude.ai. If editing is restricted, adding the plugin becomes a request for an admin.